# Handoff memo: finishing the `anthropic` Python SDK 1.x upgrade of our response-logging package

To the next maintainer: two tasks remain. The package is a library that records details of raw and streaming Claude API responses, and SDK 1.x has moved its HTTP layer from `httpx` to the fork `httpx2`.

**Task 1: retype the helpers.** On raw and streaming responses, `.http_response`, `.headers` and `.url` are now `httpx2` types. Their attributes have not changed, so the function bodies stay. Only annotations and `isinstance` checks that mention `httpx.Response`, `httpx.Headers` or `httpx.URL` need new names:

```python
import httpx2

def record(headers: httpx2.Headers, url: httpx2.URL) -> None:
    ...

raw = client.messages.with_raw_response.create(...)
assert isinstance(raw.http_response, httpx2.Response)
record(raw.headers, raw.url)
```

Make these edits in the package itself. `httpx2.alias_httpx()`, which makes `import httpx` resolve to `httpx2` process-wide, must stay off a library's import path.

**Task 2: restore the `respx` stubs.** `respx` patches `httpx`, so it stopped intercepting SDK requests without any error. The test process needs the alias to run before `respx`, `pytest-httpx` and the test modules load. An early pytest plugin provides that ordering:

```python
# tests/_alias_httpx.py
import httpx2

httpx2.alias_httpx()
```

Our `pyproject.toml` already sets `addopts = "-q"`. Extend that value; overwriting it would drop the existing option.

```toml
[tool.pytest.ini_options]
addopts = "-q -p tests._alias_httpx"
pythonpath = ["."]
```

If the pytest settings ever move to `pytest.ini`, `setup.cfg` or `tox.ini`, the same two settings work there, with the same rule about merging into `addopts`.

One caution links the tasks. While the plugin is active, `httpx` is the `httpx2` module, so a leftover `httpx.Response` check passes in tests. Search the package for those names as well as running the suite.